When an update to a workload identity federation rule in the Claude API fails with HTTP 403, look at `error.details.error_code` in the response body. Alongside the general HTTP errors that every method may produce, the beta Update Federation Rule endpoint has a specific code reported in that field with the 403 status, and its value is `sandbox_egress_restricted`.